Halfway through planning a route, a hiking guide's trip assistant stops on a Python traceback because a trail's notes file is absent or locked. The helper behind it is one line: `return open(path).read()`.

For scripts bundled in an Agent Skill (instructions and files packaged for Claude), the guidance is "solve, don't defer": the script handles its own error conditions instead of failing and leaving Claude to figure it out.

```python
def process_file(path):
    """Process a file, creating it if it doesn't exist."""
    try:
        with open(path) as f:
            return f.read()
    except FileNotFoundError:
        print(f"File {path} not found, creating default")
        with open(path, "w") as f:
            f.write("")
        return ""
    except PermissionError:
        print(f"Cannot access {path}, using default")
        return ""
```

A missing file is created with empty default content. An inaccessible file falls back to a default. Each branch prints what happened and returns `""`.